An operations lead at a marketing agency has a spreadsheet of the tools her teams use. She needs to mark which ones employees will be stopped from linking, with a work email address, to Claude accounts outside the company.

On Claude Enterprise, the setting "Restrict verified-domain connectors to your enterprise" blocks such connections for email addresses on the organization's verified domains. It covers these connectors: Airtable, Asana, Atlassian, Box, Canva, Figma, Gmail, Google Calendar, Google Docs, Google Drive, Google Sheets, Google Slides, HubSpot, Linear, Microsoft 365, Miro, Notion, Slack, Smartsheet, Tableau and ZoomInfo.

She should add one caveat to the spreadsheet. Coverage depends on the identity information that each service provides. If a service doesn't share the details needed to apply the restriction, as with some Canva Education (.edu) accounts, the connection is allowed as normal.